**`user_message_uuid` on turns started by a regular message**

In the TypeScript Agent SDK, `user_message_uuid` echoes the `uuid` of the message a Claude Code turn answers. A regular message is one sent without `isSynthetic: true`, and a turn that such a message starts answers it for the turn's entire run. One exception affects matching: Claude Code can merge several messages sent close together into a single turn, and the field then holds the `uuid` of the last one only. Use `user_message_uuids` (Agent SDK v0.3.259 or later) to match any of the merged messages.